A proxy administrator's company lets people reach Claude only from approved addresses, using IP allowlisting for Claude. His proxy sends different hostnames out through different exit points, and he wants Claude Desktop to work in full.

The host to watch is `bridge.claudeusercontent.com`. He should route it through the same proxy egress (the outbound address) that `claude.ai` and `api.anthropic.com` use.

If the proxy can't be set up that way, there's a fallback: he adds the egress address that the proxy uses for `bridge.claudeusercontent.com` to the organization's IP allowlist. That step is appropriate only when the address is dedicated to his organization. A proxy egress range that the vendor shares among tenants would also admit the vendor's other customers, so he confirms that the address is his company's alone before he adds it.